The On-Call Kit's deploy-rollout reference covers the case where the deploy queue drains but a monitoring chart flatlines after every deploy. When the metric emits one series per pod and a consumer reads the first series, the usual meaning is that the consumer is showing a dead pod's last minutes and not the live system. The fix it gives is to aggregate across series at the query, using max or sum, and never to index into the series list.